ZDR, short for zero data retention, is something threshold compaction is eligible for, with one qualification: restrictions apply to Covered Models. Threshold compaction is the Claude Platform beta feature that summarizes older conversation context on the server when input tokens reach a set threshold. Its server-side results are returned and round-tripped statelessly through the API response, meaning the client receives the `compaction` block with the summary and sends it back by appending the response to its messages.